Two questions are asked of every item in a formative math check before a teacher gets it. Can more than one answer choice be defended? Is each wrong choice one that a real student's reasoning would arrive at? Claude applies these gates from `references/verification.md` after rereading the written output, either both files in `$OUTPUT_DIR` or the slide deck and guide, then corrects problems and rewrites the files. Skipping either gate counts as a critical failure under Step 6, Verify, of k12-check-for-understanding, a skill in Anthropic's k12-teacher-skills repository.